**Letter to a client: scope notes for your field-inspection iPhone app**

Dear Ms. Okafor,

We have checked your brief against Claude for Foundation Models, the beta Swift package that we proposed for the iOS 27 build. It lets the app use Claude through Apple's Foundation Models framework. The service underneath it is Anthropic's Messages API, documented in the Claude API reference, but the package passes on only part of what that API offers.

The conversational assistant and the structured inspection summaries fit the package well. Four items in your brief do not, because Apple's provider protocol has no representation for them:

- **Summarizing the week's reports as one bulk job** relies on batch processing.
- **Uploading equipment manuals for reuse** relies on the Files API.
- **Measuring a prompt's size before sending it** relies on token counting.
- **Ending each reply at a marker such as "END"** relies on stop sequences, which a `LanguageModelSession` (Apple's conversation object) cannot accept here.

If you want to keep these four, we suggest quoting them as separate back-end work. Anthropic's Client SDKs give direct access to the Messages API in other languages.

These four come from a group of six known gaps. The remaining two are beta headers and prompt caching controls, although caching itself is automatic. Please do not read six as a final count: any feature that Apple's protocol cannot represent is absent too, so we will check each new request as it arrives.

You also asked about licensing. The package is under Apache 2.0.

Kind regards,
Daniel